Settings that do not fit the kind of cluster stop an install of self-hosted Claude Managed Agents sandboxes before Kubernetes is touched. On GKE, asking for pods kept ready in advance fails, since `sandbox.warmPoolSize` cannot exceed 0 there, and `gke.dns: nodeLocalCache` fails unless `gke.kubeDnsUpstreamIP` accompanies it. With `platform` set to `eks` or `generic`, Helm rejects hostname-based egress (`egress.mode: fqdnGke`), an explicitly named `gke.sandboxAPIVersion`, and the `cloudDns` or `nodeLocalCache` values of `gke.dns`. All of these rules belong to the `cma-sandboxes` chart.